**Redeclaring your own Go variables after the single-member enums are removed**

Your own declarations may name an enum type that v2 of the Claude Go SDK (API version `2026-10-21`) has removed, such as `BetaManagedAgentsTextBlockType`. These were enums with one member, attached to required fields, nearly all of them the `Type` of a struct under `client.Beta`. Change each such variable, field, or parameter to whatever type the SDK field has now, which lives in the `shared/constant` package. For the agent message type, the replacement is `constant.AgentMessage`, and when you need its value you call `constant.ValueOf[constant.AgentMessage]()`.